`max_iterations` bounds the loop of the Claude API tool runner (beta), but in Anthropic's Ruby SDK it has a gap. Turns that you take over, by calling `runner.feed_messages` inside `each_message` with the assistant message and your own tool results, are not counted against it. The take-over does stop the tool function. Count those turns yourself to keep the loop limited.

```ruby
runner.feed_messages(
  { role: "assistant", content: message.content },
  { role: "user", content: tool_results }
)
```